Three uploads, not one, are needed to offer an audit preparation Skill to people on claude.ai, developers in Claude Code and applications that call the Claude API. Management afterward is separate in each place too. The reason is a cross-surface limit: custom Agent Skills do not sync across surfaces in either direction, so a Skill placed on one stays unavailable on the others until it is uploaded there.